The legal-builder-hub cold-start-interview skill, from the anthropics/claude-for-legal repository, accepts two kinds of answer to its freshness-reminder question, which sets how long reference material bundled in a community skill is trusted. A single number is applied to regulatory content, and the other categories keep their defaults. The user may instead answer per category. Every answer must take one of these forms, with N a positive integer no greater than 120:

```
N days
N months
N years
```

The skill tells Claude to reject free-form prose and ask again.